`$client->messages->create()` in the Claude PHP SDK accepts a class name as its output format, written `outputConfig: ['format' => ContactInfo::class]`. For that class to work as a structured outputs schema, which shapes Claude's JSON reply, it implements `StructuredOutputModel` and uses `StructuredOutputModelTrait`. The SDK derives the schema from the PHP 8 property types and transforms it.

```php
use Anthropic\Lib\Concerns\StructuredOutputModelTrait;
use Anthropic\Lib\Contracts\StructuredOutputModel;

class ContactInfo implements StructuredOutputModel
{
    use StructuredOutputModelTrait;

    public string $name;
    public string $email;
}

$message = $client->messages->create(
    maxTokens: 1024,
    messages: [['role' => 'user', 'content' => 'Extract the contact: Raj Rao (raj@example.com).']],
    model: 'claude-opus-5-6',
    outputConfig: ['format' => ContactInfo::class],
);
```